More than 2 million users worldwide in less than six months is the growth figure that Anthropic's case study reports for Base44, the app builder for people who don't write code. The case study links the number to a platform that had Claude as its creative center, handling planning and user interface (UI) work for the apps that users described in natural language.